Microsoft warns against deleting individual manifest files because all add-ins may stop loading, but the claude-for-msft-365-install `debug` command says this does not concern sideloaded entries, which are safe to remove by ID. The warning is about the cache for centrally deployed (Admin Center) add-ins on Windows, `%LOCALAPPDATA%\Microsoft\Office\16.0\Wef\<guid>\…`, where opaque hashes rather than IDs name the files. For a stale central Claude for Office update, the command favors waiting out the service TTL or redeploying under a fresh `<Id>`, and its `clear-addin-cache` scripts intentionally do not touch that cache.